**Exactly which files go into the eval scaffold's harness hash?**

Three things are hashed by the harness-integrity gate, the change check that the eval runner performs in the `/claude-api hillclimb` loop:

- the runner itself
- any lockfile beside the runner or in the directory it is run from
- the files listed in `_state.json.harness_paths`

The runner compares the result with the hash last recorded through `--approve-harness`. When the two differ, it exits with code 2. Editing the runner script, updating a covered lockfile or touching a listed file can therefore each cause that exit. Files missing from `harness_paths`, along with `node_modules/` and interpreter or SDK versions, fall outside the hash. Recording a new hash is the user's job, after seeing the diff.